`GET /v1/compliance/activities`, the Claude API's compliance activity endpoint, returns a paginated list of activities for the authenticated tenant. Its optional `activity_types[]` query parameter narrows that list by type, and the accepted values include Smart Reports types (names beginning `claude_insights_`), plugin types (`claude_plugin_`) and Claude project types (`claude_project_`). A request that uses `activity_types[]` cannot also use `exclude_activity_types[]`.

```
GET /v1/compliance/activities?activity_types[]=claude_insights_report_triggered&activity_types[]=claude_plugin_created&activity_types[]=claude_project_created
```